**Q: By my math, 20 ms of audio at 32000 Hz is 640 samples. Is that what the Zoom plugin's virtual mic example sends per call?**

Yes. The send loop in `VirtualMic`, the Windows Video SDK example in the Zoom plugin of Anthropic's knowledge-work-plugins repository, sends 20 ms chunks of 640 16-bit samples, which is 1280 bytes. It keeps going while the sending flag is set and the sender pointer is valid, via `while (m_sending && m_sender)`. `SAMPLE_RATE` is 32000.

```cpp
const int SAMPLES_PER_CHUNK = 640;
const int BYTES_PER_CHUNK = SAMPLES_PER_CHUNK * sizeof(short);

ZoomVideoSDKErrors err = m_sender->send(
    buffer,
    BYTES_PER_CHUNK,
    SAMPLE_RATE
);

if (err != ZoomVideoSDKErrors_Success) {
    std::cout << "Audio send error: " << err << std::endl;
}
```

Each call returns a `ZoomVideoSDKErrors` value. Anything other than `ZoomVideoSDKErrors_Success` is printed to the console.